**How fast can one leaked developer token turn into a full cloud takeover? Any real case?**

Roughly three hours, in one case Anthropic described. Its September threat intelligence report covered a compromise that began with a single stolen developer token and ended with full administrative control of a cloud environment in about that time. Michael Moore, Anthropic's Cybersecurity Lead, cites the case in his December 2026 article "Seven security projects for defenders to start now." He uses it to support his point that what has changed for security teams is how much time they have when something goes wrong.